The file `references/api.md` in the datadog-api skill is an endpoint reference for the Datadog REST API. The skill belongs to the datadog plugin in Anthropic's claude-tag-plugins GitHub repository, a collection of plugins that connect the @claude agent to common SaaS services. Its table of contents has fourteen topics: validation and org, metrics, logs, monitors, downtime, dashboards, SLOs, events, APM/traces, incidents, notebooks, hosts and tags, users and teams, and RUM. The full path in the repository is `datadog/skills/datadog-api/references/api.md`.